**The branch for a text-only reply**

At a public aquarium, staff ask an assistant to model water chemistry for a new tank. The assistant replies that the model run has started, and the developer's script then needs users to type "done yet?" to see anything more.

Async tools on the Claude Messages API let the loop deliver the output itself as a late result, meaning a final result sent after the call's first, running one. Anthropic's Python tutorial handles a response with no `tool_use` blocks this way:

```python
if not calls:
    add_response(response.content)
    late_results = take_finished(MAX_IDLE_SECONDS)
    if not late_results:
        return
    add_results(late_results)
    continue
```

`add_response` stores the reply. `take_finished` waits up to `MAX_IDLE_SECONDS` (1800) for a running call to finish and collects final results. An empty list ends the loop. Otherwise `add_results` stores them and `continue` sends the next request. The model must support async tools.